Her workflow file is finished, and the developer of a pottery studio's class-signup site is stuck on line three of the Python script: what should she hand the Claude client as a login when it runs in GitHub Actions?

Nothing, because the job uses Workload Identity Federation (WIF), where a GitHub identity token is exchanged for a short-lived Anthropic access token. A client from the Anthropic Python SDK created without credentials reads `ANTHROPIC_FEDERATION_RULE_ID`, `ANTHROPIC_ORGANIZATION_ID`, `ANTHROPIC_SERVICE_ACCOUNT_ID`, `ANTHROPIC_WORKSPACE_ID` and `ANTHROPIC_IDENTITY_TOKEN_FILE` from the job environment. An earlier step must have written GitHub's token to that file.

```python
import anthropic

client = anthropic.Anthropic()

message = client.messages.create(
    model="claude-opus-5-6",
    max_tokens=1024,
    messages=[{"role": "user", "content": "Hello, Claude"}],
)
print(next(block.text for block in message.content if block.type == "text"))
```

The final line walks through `message.content`, takes the first block whose `type` is `text`, and prints the reply from `claude-opus-5-6`.